"Rabbit holes eliminated" and "Confidence" are the last two fields of an investigation entry in `lessons.md`, the incident log template of Anthropic's On-Call Kit. The first pairs each hypothesis with the evidence that killed it. The second gives an approximate percentage and names what the remaining percentage is.

```
- Rabbit holes eliminated: {{hypothesis → the evidence that killed it}}
- Confidence: {{~N%, and what the remaining % is, named}}
```

In the template's example investigation, the hypothesis "receiver was down" is eliminated by an uptime graph that stayed flat-green all week.